**`spec has neither content nor url` and `other_error` in Claude for Microsoft 365**

`spec has neither content nor url` is one `reason` that the Claude for Microsoft 365 add-in can put in its `Bootstrap skill failed to load` OpenTelemetry warning record. It identifies an entry in a bootstrap endpoint's `skills` array of admin-provisioned skills whose `content` and `url` are both missing or empty. The value `other_error` is the catch-all for any failure that has no `reason` value of its own, such as `content` that isn't valid base64. With `other_error`, the record's `exception.type` field holds the name of the error.